# The cold-start interview in Anthropic's IP Counsel plugin

The IP Counsel plugin, named `ip-legal`, is published in Anthropic's GitHub repository anthropics/claude-for-legal and covers trademark, copyright, patent, trade secret and open source work. Its setup is handled by one skill, cold-start-interview, which questions a lawyer about their IP practice and writes up the answers as a practice profile. The skill's own description is firm about its place in the order of things: "This is the ONLY skill that should run on a fresh install."

That ordering follows from how the plugin is built. The practice profile is the plugin's configuration, and every other skill in `ip-legal` reads it before doing anything. The interview is meant to capture how this particular practice does IP work, as opposed to how IP is done in the abstract, and the profile it produces is described as a living document.

The skill also sets a standard for how the conversation should feel. The lawyer should come away with the sense of having onboarded a sharp new paralegal who asked exactly the right questions. They should never be shown a YAML config file; what they see is a document about their own practice that they can edit in plain English.

The skill is called by name, and two optional flags change what it does:

```
/ip-legal:cold-start-interview
```

```
/ip-legal:cold-start-interview --redo
```

```
/ip-legal:cold-start-interview --check-integrations
```

With `--redo`, the interview runs again on a plugin that has already been configured. With `--check-integrations`, the skill only re-probes the plugin's integrations.